**Keeping Claude project access in step with a changing team**

*Our department has constant turnover, and I'm tired of updating the member list of our Claude project by hand. Can access just track who's in the department?*

It can if you share the project with a group instead of with individuals. This requires a Claude Enterprise plan and is currently in beta. Access then follows group membership. Someone who joins the group later gains access automatically, and someone who leaves loses it, unless they have access to the project another way. Deleting the group removes its access to any projects that were shared with it. An admin must first turn on "Share projects with this group" in the group's visibility settings.